A new hire at a logistics company sees a startup notice in Claude Code about a pre-approved git command. He searches every settings file he owns and finds nothing to edit.

The notice concerns a `Bash` allow rule whose `*` comes before the rest of the command, such as `Bash(git * main)`, which also approves inserted options without a prompt. He runs `/permissions` in the session and selects the rule, and its details read `From enterprise managed settings`. In the full text of the warning, the parentheses that name the source read `managed policy settings`. Both labels mean that the rule comes from managed settings, and he can't clear the warning himself. He forwards it to whoever maintains the company's managed settings, who can narrow the rule to something like `Bash(git checkout main)`.